`amount`, nested in the `max_list_cost` of a Claude Managed Agents (beta) session `budget`, is a whole number of US cents written as a string. Reading it as dollars gives a cap that is wrong by a factor of 100: `"500"` means $5, and `"125"` means $1.25. The API takes a string here in place of a number so that no floating-point rounding is ever applied to the cap.

```json
{"amount": "500", "currency": "USD"}
```